The model picker in a note-taking app still lists two older Opus versions, and the app's customers connect through different providers: some through the Claude API, others through Amazon Bedrock or Google Cloud. The maintainer needs to decide which entries to hide or label, and for whom.

Lifecycle status depends on who operates the platform. On the Claude API and the other Anthropic-operated platforms, Claude Opus 4.1 is retired and Claude Opus 4.5 is deprecated, so the picker can drop the first and flag the second for those customers. Amazon Bedrock and Claude Models on Google Cloud (Google managed) set their own retirement schedules, so Anthropic's status does not settle the question there, and the maintainer has to follow each provider's schedule.

If the app uses prompt caching on these models outside Bedrock, the minimum prompt length is 1,024 tokens for Opus 4.1 and 4,096 for Opus 4.5.